**Hunting for the per-tool registration step**

Coming from another language, Mei expected to add each function to her server with a separate call. She has written two annotated Java weather methods and cannot find where to list them one at a time.

The Spring AI Java weather server for the Model Context Protocol (MCP) relies on annotations and auto-configuration. The class holding the `@Tool` methods, `WeatherService`, is marked `@Service`, which auto-registers it in the application context:

```java
@Service
public class WeatherService {
    // methods annotated with @Tool
}
```

The auto-configuration then registers the tools with the MCP server automatically. Mei still adds one bean to her Boot application class, where `MethodToolCallbackProvider` converts the `@Tool` methods into callbacks the server uses:

```java
@Bean
public ToolCallbackProvider weatherTools(WeatherService weatherService) {
    return MethodToolCallbackProvider.builder().toolObjects(weatherService).build();
}
```

The project needs Java 17 or higher and Spring Boot 4.1.x or higher.